Weddings with many vendors take a planning agent 40 turns to arrange, while small ones take 10. The developer budgeted four times the cost for the long jobs, and the Claude API invoice came in well above that.

By default, every turn of an agentic task resends the whole growing conversation: the system prompt, the tool definitions and all prior turns. A 40-turn task therefore sends its first turn 40 times, and task cost grows with roughly the square of the turn count.

Prompt caching, requested with `cache_control`, is the lever to turn on first. It does not stop the resending. Each resend costs a tenth as much or less, with the exact cache-read price depending on the model, and it processes faster. Each turn pays the 1.25x cache-write rate only for what is new, such as the latest florist quote.